**Fine from the terminal, broken in the browser**

At his desk, Dmitri connects his inventory MCP server to Claude Code without trouble, and `curl` returns a response too. The same URL added as a connector on claude.ai gives "Couldn't reach the MCP server." He cannot see why one Anthropic product succeeds and another fails.

They connect from different places. The Claude Code CLI and `curl` make requests from Dmitri's own machine, whereas claude.ai makes them from Anthropic's servers. If the hostname resolves differently inside and outside his network, a setup called split-horizon DNS, claude.ai may be getting a private IP address, and Claude rejects any address that is not globally routable.

A test from his desk cannot reveal this. Dmitri should run `dig +short` on the hostname from a machine outside his network, or use a public DNS lookup service, and confirm that every returned address is globally routable.